**Q: With the initiating-coverage skill, any 25 charts will do as long as I hit the count, right?**

No. The initiating-coverage skill in Anthropic's anthropics/financial-services repository, which builds equity research initiation reports in five tasks, marks four charts as mandatory:

- chart_03: revenue by product, as a stacked area chart
- chart_04: revenue by geography, as a stacked bar chart
- chart_28: DCF (discounted cash flow) sensitivity, as a heatmap
- chart_32: the valuation football field, which shows valuation ranges as horizontal bars

The skill checks for these four twice. One check comes at the end of Task 4 (Chart Generation), and the other is in the input verification of Task 5 (Report Assembly). If that second check fails, the instruction is to stop and complete the missing task first.